# Questions about formatting a Claude Code status line

**Is there a formatting API?**
The interface is the script's output. Claude Code sends JSON session data to the script on stdin and displays what it prints to stdout, so rows, colors and links all come from the text that the script emits.

**Can the status line have more than one row?**
Yes. Each `echo` or `print` statement is shown as a separate row. This Bash script uses the JSON parser `jq` and produces two rows:

```bash
#!/bin/bash
input=$(cat)
echo "$input" | jq -r '.model.display_name'
echo "$input" | jq -r '.workspace.current_dir'
```

**How do I add color?**
Include ANSI escape codes in the printed text. `\033[32m`, for instance, selects green. The terminal has to support these codes for the colors to show.

**Can part of the line be a link?**
Wrap the text in OSC 8 escape sequences to make it clickable. People open the link with Cmd+click on macOS or with Ctrl+click on Windows and Linux. The feature depends on a terminal that supports hyperlinks, and iTerm2, Kitty, and WezTerm are examples of terminals that do.

**How much room does an emoji take?**
When adding up the width of a line, count an emoji such as 📁 as two columns.